# Worked example: one user, three requests, three last-activity dates

An organization on a Claude Enterprise plan, with last-activity reporting enabled, queries the Claude API's List User Activity endpoint (beta organization analytics). Its API key has the required `read:analytics` scope and travels as a Bearer token. Suppose that one member was active on 3, 10, 18 and 30 November 2026 (UTC) and belonged to a particular RBAC group only until 12 November. The field under study is `last_activity_date`, the latest UTC day with counted activity in the requested window.

**Request 1: a single day.** With `date=2026-11-03`, the member's `last_activity_date` is `2026-11-03`, because single-day mode returns the requested date. Later activity plays no part.

**Request 2: a date range.**

```bash
curl -G https://api.anthropic.com/v1/organizations/analytics/users \
    -H 'anthropic-version: 2026-10-21' \
    -H "Authorization: Bearer $ANTHROPIC_API_KEY" \
    -d starting_date=2026-11-01 \
    -d ending_date=2026-11-30
```

The result is `2026-11-18`. In date-range rollup mode `starting_date` is inclusive and `ending_date` is exclusive, so 30 November falls outside the window. Activity from October could never appear either, since the value is never earlier than the window start.

**Request 3: the same range, filtered by group.** With the group's ID in the shell variable `GROUP_ID`:

```bash
curl -G https://api.anthropic.com/v1/organizations/analytics/users \
    -H 'anthropic-version: 2026-10-21' \
    -H "Authorization: Bearer $ANTHROPIC_API_KEY" \
    -d starting_date=2026-11-01 \
    -d ending_date=2026-11-30 \
    --data-urlencode "filter[]=rbac_group_id:$GROUP_ID"
```

Now the value is `2026-11-10`. A `filter[]` request counts only the days that match, and a group filter yields the last day of activity while the user was a member. The other metrics on the row follow the same rule.